Two tickets reach the help desk of a marketing agency on the same morning. One designer can no longer share her Claude artifact with the whole company, and an account manager cannot email a client an invitation to his. Lena suspects a single settings change.

They are separate settings, and the Claude Compliance API logs them separately. In the feed at `GET /v1/compliance/activities`, a `ClaudeOrganizationSettingsUpdated` activity lists changed settings in its `updates` array. `artifact_organization_wide_sharing_enabled` records a change to the artifact organization-wide sharing setting, which matches the designer's ticket. `artifact_outside_organization_invites_enabled` records a change to the setting that allows email invitations to an artifact for people outside the organization, which matches the account manager's.

Both entries carry `previous_value` and `current_value` as optional booleans that may be null, so Lena checks each type independently.